An amount within ±20% of the sub-transaction's fiat value and a creation date in the 60 days up to the transaction's timestamp are the two windows used to find an ERP invoice or bill for a known transaction hash. The window ends at the payment because the `tres-invoice-bill-matching` skill of the TRES Finance plugin for Claude Code holds that these documents are never issued after it, so future-dated ones are ignored. The date filter is `dateCreated_Range = [tx.timestamp − 60d, tx.timestamp]`, applied to `erpBills` for every outflow and to `erpInvoices` for inflows that got no backend suggestions.